A hackathon team building a code quality bot starts from Anthropic's Python tutorial for async tools, which run slow calls in the background on the Claude Messages API. One teammate's run prints `Claude stopped early: max_tokens` and no report. Another teammate's run exits with a 400 error.

The first message comes from the loop, which ends whenever the stop reason is neither `tool_use` nor `end_turn` and leaves that response out of `messages`. The remedy is to raise `max_tokens` in the loop's request and run the program again. The tutorial starts at 1024, so the team might write:

```python
response = client.messages.create(
    model="claude-opus-5-6",
    max_tokens=4096,
    tools=tools,
    messages=messages,
)
```

The 400 error needs a different step. It comes with a message, and the team looks that message up in Anthropic's list of async tool errors.